`deprecated.html` is the file that the Zoom plugin's Android Reference Map advises reviewing in each SDK version package of the Zoom Contact Center Android SDK. The map's deprecation notes add a second piece of advice: keep runtime guards for enum or value additions and for optional callbacks. The Zoom plugin is a partner-built Claude plugin in the GitHub repository anthropics/knowledge-work-plugins, and the map is part of its contact-center skill.